**Telling a lead agent who its helpers are**

A developer at a travel-planning startup manages agents with the Anthropic Terraform provider. The trip planner should pass flight research to a separate researcher agent and split long itineraries among copies of itself.

Both needs go in a `predefined_agents` list inside the agent's `multiagent` argument. `subagents.enabled.predefined_agents` lists the agents it can delegate to, and `workflows.enabled.predefined_agents` lists the agents a workflow can use. An entry naming an agent has the shape `{ agent = { id = ..., version = ... } }`. A `{ self = {} }` entry lets the agent delegate to its own copies.

```hcl
multiagent = {
  multiagent_20261001 = {
    subagents = {
      enabled = {
        predefined_agents = [
          { agent = { id = anthropic_beta_agent.researcher.id, version = anthropic_beta_agent.researcher.version } },
          { self = {} },
        ]
      }
    }
  }
}
```

This argument belongs in the planner's `anthropic_beta_agent` resource.